**Network, privacy and parsing risks from images in MCP**

Fetching and displaying an image supplied by a Model Context Protocol (MCP) server exposes the consumer to three kinds of risk: network, privacy and parsing. The 2026-07-28 specification makes guarding against them mandatory (MUST). Neither the descriptive fields nor the image bytes can be trusted, and this holds for anything that arrives through the `icons` property.